Lena, who administers claude.ai for a consultancy, wants spend for cost code CC4410 together with everything nobody has coded yet. The `tags` filter of the Claude API's Get Cost By Dimension endpoint covers both in one call. Values for one key combine with OR, and an empty value matches usage with no value for that key.

```http
GET /v1/organizations/analytics/cost?starting_at=2026-09-01T00:00:00Z&tags[claude_project][cost_code][]=CC4410&tags[claude_project][cost_code][]=
anthropic-beta: analytics-usage-cost-2026-08-24
```

A second key would narrow the result, because different keys combine with AND. A request may hold at most 20 values across all keys. The filter can appear in request logs, and it gets a 400 for a parent organization's API key or where these tags can't be used. This beta endpoint needs the `read:analytics` scope or an Admin API key and rejects organizations with HIPAA readiness enabled.